A bug-fixing agent built on the Claude API solved just enough eval tasks at a cheaper setting to clear the bar, and its developer is ready to treat that setting's cost as the number to beat.

One run is too few here. In an eval-driven walk over model tiers and effort levels, the passing cell becomes the incumbent and its cost, c*, decides which other cells get pruned. Promotion near the quality floor needs n >= 2: if the margin over the floor is inside the noise bar established from baseline repeats, run the cell a second time before c* moves.

The spread can be large. In one measured case, a winner passed at 11 of 20 on one repeat and later drew 6 of 20 on the identical configuration. Measure the noise on the agent's own eval.